**What is the skill-development skill in plugin-dev, and when does it come into play?**

It is one of the seven skills in the plugin-dev toolkit, which lives in Anthropic's GitHub repository anthropics/claude-plugins-official. At version 0.1.0, skill-development gives guidance for creating effective skills for Claude Code plugins. Its description lists the requests it is meant for: a user who wants to "create a skill", "add a skill to plugin", "write a new skill", "improve skill description" or "organize skill content". The same description also covers a user who needs guidance on skill structure, progressive disclosure (loading a skill's content in stages) or skill development best practices for Claude Code plugins.